Claude Managed Agents is used inside Anthropic as well as by outside customers. In its article announcing the product, dated April 8, 2026, Anthropic states that its own sales team runs its inbound on Managed Agents. The statement follows Anthropic's descriptions of customer deployments at Notion, Rakuten, Asana, Vibecode and Sentry.